# Questions and answers: version-dependent behavior in Claude Desktop on 3P configuration

Two Claude Desktop version numbers matter when you manage third-party inference settings: 4.23118.0 and 4.4212.0.

**Which version do I need for the JSON config (redacted) export?**
Claude Desktop 4.23118.0 or later. The option is in the **Export** menu of the in-app configuration window when the window is read-only, and it produces a file to import into the Enterprise Admin Console.

**What puts the window in read-only mode?**
A managed profile on the device that sets any key other than app-behavior keys. The window then shows the deployed values. To create a new configuration, switch to a device that does not carry such a profile.

**Were API keys in `configLibrary/` always encrypted?**
No. Versions earlier than Claude Desktop 4.4212.0 left the API key unencrypted in the files of that directory.

**How is the key stored from 4.4212.0 on?**
Where the app is able to use the device's secure storage, the key in the `configLibrary/` files is encrypted for the OS user account that saved it.

**Can I put `configLibrary/` files into a disk image, profile template, or setup script?**
Don't set up other devices or user accounts that way. When the key is encrypted for the original account, a different device or account gets the banner **Claude can’t read your saved key**. No sessions start there until the user types in the key and restarts Claude Desktop.